**The `--plugin-dir` flag in Claude Code**

`--plugin-dir` is a command-line flag that makes Claude Code load a plugin directory for one session, with no installation. A mod is a plugin with a JavaScript or TypeScript hooks module (supported in v2.1.287 or later), so the flag also loads mods you are still writing. For a mod in the directory `./first-mod`, run:

```bash
claude --plugin-dir ./first-mod
```